**Planning a very large run: item count and partial failure**

A dynamic workflow run in Claude Managed Agents (beta) is a job that the session's agent divides among many agents, following a workflow it writes from its `system` prompt. Small runs need little planning. Large ones raise two questions that the prompt should answer in advance.

The first is arithmetic. Suppose an agent must audit 800 supplier invoices. An audit is a case where overlooking something is expensive, so the prompt asks a second agent to review every invoice, including the unflagged ones, and to have failures redone and reviewed again. That review costs about one more agent for each item, which puts the plan near 1,600 before any rework. A run's limit is 1,000. The remedy is batching: when a job with reviews might cross the limit, each agent takes several items. With four invoices per agent, the plan drops to about 200 readers and 200 reviewers. Had the user asked for a cheap or quick pass, the review would be left out entirely.

The second question is what happens when one agent among hundreds fails. The prompt should say that the run carries on and that the gap is reported. The contract-review wording is "One agent failing must not fail the run. List a contract whose agent failed as not covered." An invoice auditor uses its own noun.

Both answers fit in a few sentences:

```text
In a run, give each agent four invoices. Then have a second agent review every invoice, not only the flagged ones, and look for what the first one missed. Anything that fails review is redone and reviewed again.
One agent failing must not fail the run. List an invoice whose agent failed as not covered.
```